The `--worktree` flag and the `claude agents` view in Claude Code both gained support for GitLab merge request URLs in version 2.1.233 (August 14, 2026). A merge request, abbreviated MR, appears in the `claude agents` view in the form `!N`, an exclamation mark followed by its number.

```
claude agents
```